A session that the host holds on a Claude Code self-hosted runner through `--hold-idle-file` is still released 1440 minutes after it went idle, by default. That ceiling is `--max-hold-min`, available from Claude Code v2.1.311, or `SELF_HOSTED_RUNNER_MAX_HOLD_MS` in milliseconds. It must exceed `--release-idle-session-min`, the ordinary idle-release time, or no hold takes effect; setting it to `0` switches holding off. Self-hosted environments run Claude Code cloud sessions on your own hosts and are a Team and Enterprise public beta.

```bash
# Four hours
export SELF_HOSTED_RUNNER_MAX_HOLD_MS=14400000
```